Developers who already know OAuth will recognize the steps that link a customer's Claude organization to an app for Linked billing in Claude Platform OAuth (beta). A user approves the app at `auth.claude.com`, a one-time code travels back through the browser, and the product's back end swaps it for OAuth tokens and a connection ID. This is the authorization code flow with PKCE.